**Where a new chart or board goes in the email agent**

A developer who wants the claude-agent-sdk-demos email agent to display stored data in chat, such as expenses, packages or tasks, writes a React component in TypeScript and saves it with the `.tsx` extension. Under the UI state and components design for this Claude Agent SDK demo, that file belongs in `agent/custom_scripts/components/`, next to examples like `task-kanban.tsx`, `package-timeline.tsx` and `spending-chart.tsx`. Components that are loaded dynamically have a separate location, which is `client/components/custom/`.